The treasurer of a small investment club, Helen, has been asked to report what a market tool promises before members consider linking their accounts to an AI assistant. She needs the wording and she needs to say who is making the promise. The Webull listing in the Claude marketplace calls the product Webull MCP and says it "brings institutional-grade market intelligence to your fingertips". The listing describes it as combining real-time data, deep analytics and portfolio visibility with "bank-level account security", so that users can "research, monitor, and act with confidence". In her notes Helen attributes each phrase to the listing, since these are its own claims about the plugin, and she reads them to the club as quotations.